**Q: So here's my idea: after a few exchanges, my app offers the user a hint about what they could type next, based on what's been discussed. Do I have to build that from scratch, or does the TypeScript Claude Agent SDK have something?**

The SDK has a method for it. Version 0.2.47 of the Claude Agent SDK for TypeScript added `promptSuggestion()` on `Query`. Calling it requests prompt suggestions based on the current conversation context, which matches the hint you describe. It is a method on the `Query` object and not a standalone function, and it requires version 0.2.47 or later.